# Recipe in Python: building the completion entry

This recipe is for Python applications that handle calls from Claude's browser use tool (`browser_toolset_20260801`) themselves and return results to the Messages API. Downloads are reported through `state_changes` entries in a `browser_state` block. An entry holds only the fields declared for its `type`: `download_started` takes `download_id` and `url`, `download_failed` adds an optional `error`, and `download_completed` adds an optional `path` and `size_bytes`.

```python
def completion_state(tabs, download_id, url, path, size, readable_by_other_tool):
    entry = {
        "type": "download_completed",
        "download_id": download_id,
        "url": url,  # already sanitized
    }
    if readable_by_other_tool:
        entry["path"] = path
    if size is not None:
        entry["size_bytes"] = size
    return {"type": "browser_state", "tabs": tabs, "state_changes": [entry]}
```

The `readable_by_other_tool` flag encodes the rule for `path`: include it only when another tool in the same environment, such as the bash tool or `file_upload`, can read the file at that location. When `path` is left out, `download_id` is the sole identifier of the download. The `tabs` argument must be the full inventory of open tabs.

Place the returned block in the `content` of the call that was running when the file finished, next to that call's usual output. For a `screenshot`, that means the image, a text block like `Screenshot captured.`, and the block. With `"dl-1"`, the URL `https://example.com/pricing/price-list.csv`, the path `/home/user/downloads/price-list.csv` and size `48213`, the API gives Claude `Screenshot captured.`, a blank line, and a line like this:

```text
Download completed with download_id: dl-1, URL: "https://example.com/pricing/price-list.csv". Saved to "/home/user/downloads/price-list.csv". Size: 48213 bytes.
```